**Q: A coworker's first `ant auth login` asked her to pick an organization. Mine went straight to workspaces. Did I miss a screen? And am I stuck with what I chose?**

You missed nothing. On the first sign-in, Claude's `ant` CLI asks everyone to select a workspace, but the organization choice appears before it only for people who belong to more than one organization. Your coworker evidently belongs to several, and you belong to one.

The choice isn't permanent. The stored access token covers the workspace you selected, and the CLI has authentication options for switching to another workspace or organization. Those options also cover signing in on a computer with no browser, since `ant auth login` normally opens one.